**Q: My Claude Code Action workflow is failing to authenticate. The rule is only about not committing keys, as far as I know, so I was going to print the workflow variables to the log and paste my token into an issue for a teammate to check. Fine?**

No, the advice reaches beyond commits. The authentication best practices in the Claude Code Action setup guide include two warnings that cover exactly these ideas. One says "Never share API keys or tokens in pull requests or issues", which rules out pasting the token into an issue. The other says "Avoid logging workflow variables that might contain keys", so leave any variable that could hold an API key or token out of the log.